**The "Usage credits required for 1M context" message**

"Usage credits required for 1M context" is a message shown in Claude Code, Anthropic's agentic coding tool. Version 2.1.268 improved its text by adding a point about timing. It now says that usage credits turned on in the middle of a session take effect after restarting Claude Code.